Personal Finance in Claude (beta, US only, Pro, Max, and Ultra plans) gives Claude read access to this data for the accounts a user shares:

- Bank names
- Account names, types, and last four digits
- Balances and credit limits
- Up to 24 months of transactions, with amount, date, merchant, category, and the bank's description

Plaid, the network that connects to the bank, passes along only the last few digits of each account number, usually four. Claude may still see a full number if the bank writes it into an account's name or a transaction's description.